# Troubleshooting: a 400 on Claude Haiku 5.5 after disabling thinking

**Symptom.** A Claude API request to Claude Haiku 5.5 returns a 400. It sends `block_binding` in order to get `drop_block` behavior, and it also sends this thinking setting:

```json
{"type": "disabled"}
```

**Cause.** The disabled type is valid on Claude Haiku 5.5 when effort is `high` or lower. The combination is the problem: `block_binding` requires adaptive thinking on this model, so the two together are rejected. `drop_block`, the mode that discards thinking blocks whose preceding conversation was edited, does not exist for a request with thinking disabled.

**Fix for the 400.** Either remove `block_binding`, or change the thinking setting to:

```json
{"type": "adaptive"}
```

**Disabling thinking does not switch off the check.** The prefix check, which verifies that the conversation before a replayed `thinking` block is unchanged, still applies to blocks already in the history. An edited history sent to Claude Haiku 5.5 with thinking disabled and only the preserved-thinking beta header was observed to list `thinking_mismatch_allowed`. Two remedies work in this mode: only append to the history, or strip the thinking blocks starting at the edited turn and continuing to the end.

**Why this may be new to you.** Claude Haiku 4.5 has no prefix check, so a harness that edited history safely there can break on Claude Haiku 5.5, where such an edit is a 400 in `"error"` mode and a `prefix_binding_mismatch` drop in `"drop_block"` mode.

**A lookalike with another cause.** A drop reported as `organization_binding_mismatch` is not about edits. Claude Haiku 5.5 blocks stay with the account that produced them or a linked one, and a block sent by any other account is dropped.